The `ultracode` keyword starts a Claude Code dynamic workflow, a script orchestrating many subagents, only when it appears in a prompt you type yourself. That covers the interactive prompt, an IDE extension panel, a Remote Control client, and an Agent SDK application that stamps keyboard input's `origin` as `{ kind: "human" }`. The keyword starts nothing when it arrives through:

* a prompt passed with `-p`
* an Agent SDK prompt sent without the human-input stamp
* a scheduled task prompt
* a webhook payload or pull request comment relayed into the conversation